**Cancelling or resuming the Team-to-Enterprise upgrade credit**

The monthly usage credit an organization receives for upgrading from the Claude Team plan to the Enterprise plan is accompanied by a recurring monthly charge. When an organization admin cancels the credit and its charge, the Compliance API logs an `action` of `cancelled`; turning them back on logs `resumed`, and `unspecified` is the remaining value. In `GET /v1/compliance/activities`, the record's type is `claude_enterprise_upgrade_credit_updated`.